# Support reply: "Foundry is listed, so why can't my PHP client fall back?"

**Customer question.** Our PHP app calls Claude through Microsoft Foundry, and a Rust worker calls the Claude API. We want both to retry refused requests on another model. Which class do we add?

**Reply.** The feature that you mean is client-side refusal fallback, which is in beta on Microsoft Foundry as well as on the Claude API, Amazon Bedrock, Amazon Bedrock (bedrock-runtime), Claude Platform on AWS, and both the Anthropic managed and Google managed forms of Claude Models on Google Cloud. Platform availability and SDK support are separate matters, and your two programs both hit an SDK limit.

The middleware only acts on Create a Message calls made through the beta namespace, streamed or not. It lets every other call through untouched, and if the first request fails with an error, that error reaches you as it normally would. The PHP client for Microsoft Foundry has no beta namespace, and neither does the PHP client for Amazon Bedrock (`bedrock-mantle`). On those two clients, your own code has to perform the retry.

Your Rust worker has a simpler obstacle: the Rust SDK doesn't include the middleware. The `ant` CLI lacks it too.

For a PHP client that does have the beta namespace, the class is `RefusalFallbackMiddleware`. Create the state with `new BetaFallbackState()`, then hand it over either in the `fallbackState` request option or as the constructor's `state`. To be told about each handover, set `onFallback`, which has no default. It runs ahead of every retry and receives the refused message, the entry about to be used, and that entry's index.